Anthropic's cap benchmark gives a plain API agent loop one attempt at each of about 130 repository tasks. For Claude Opus 5.5 and Claude Fable 5.2, any turn that reached the output cap ended the attempt. At a cap of 16,384 tokens, the attempts ended this way were:

- Claude Fable 5.2: 226 attempts, of which 20 still passed.
- Claude Fable 5.1: 117 attempts, of which 9 still passed.
- Claude Opus 5.5: 66 attempts, of which 1 still passed.